**Q: I'm tired of copying the same Bedrock call around my notebook. Is there a tidy Python helper for Claude on Amazon Bedrock that works both with and without a system prompt?**

Make the system prompt (the text that gives Claude a role) an optional argument:

```python
def chat(messages, system=None):
    params = {"modelId": model_id, "messages": messages}
    
    if system:
        params["system"] = [{"text": system}]
    
    response = client.converse(**params)
    
    return response["output"]["message"]["content"][0]["text"]
```

The function uses `client`, your Amazon Bedrock client, and `model_id`, which identifies the Claude model. It builds the parameters, adds `system` only when you supply a value, calls `converse` and returns the text of the reply. Calling `chat(messages)` gets Claude's default self, while passing a `system` value makes Claude adopt the role it describes.